After you send Anthropic a Linked billing app (Claude Platform OAuth, beta), or a change to one, you can follow the outcome in the Claude Console. While Anthropic is still reviewing, the status reads **In review**, and if Anthropic doesn't approve, it reads **Not approved**. A live app that any eligible customer can link to shows **Active**, and an unpublished one shows **Testing**. All four appear at platform.claude.com/customers/oauth-apps, which is the OAuth apps page.